**I highlight text constantly while I read code, and Claude Code in VS Code keeps including it with my prompts. As far as I know, the only fix is dismissing it by hand every time. True?**

Not on Claude Code v2.1.300 or later. From that version, you can turn off the VS Code setting called Attach Selection, whose ID is `claudeCode.attachSelection`. With it off, the Claude Code extension stops sending your selected text automatically. The manual approach you describe, clicking the **X** beside the selected line count in the prompt box, removes one selection at a time. If you are on a version earlier than v2.1.300, you don't meet the setting's requirement.